Database schemas, API contracts, and caching layers are three parts of a system that a performance fix may have to touch. When an optimization reaches any of them, Anthropic considers terminal integration essential for implementing it. The tool that supplies this integration is Claude Code, Anthropic's agentic terminal coding tool. The claim comes from the October 6, 2025 article "Optimize code performance quickly."